An answer that ran into `max_tokens` during a Claude API eval was cut short, so averaging it in as incorrect would distort the score. It still needs to be visible: the report should count it and show it. To make that possible, the runner saves the `stop_reason` on every row that yielded output, and for the clipped ones it adds the marker `status: truncated`.